**Navan (Claude marketplace plugin)**

Navan is a plugin listed in the Claude marketplace, at claude.com/marketplace/plugins/navan. Its listing describes it in one line: "Access and analyze your Navan financial and travel data." A plugin here is an addition that a user brings into Claude, and the Navan page carries an "Add to Claude" button for that step. The listing also names the tools that the plugin supplies, among them `expense___admin_summarizeSpend` and `expense___admin_searchTransactions`.